An engineer at a property-management firm heads into an afternoon of meetings and types:

```
/claude-api latency-optimize find what you can, I'm out for two hours, keep it under fifty dollars
```

Her tenant-reply drafter runs on the Claude API, and she half expects to come back to whatever setup is fastest, including pricier ones. The fifty dollars does not mean that. It is a budget for measuring: consent to spend up to that amount on timing runs. A cost limit per task is a separate number, covering how much each drafted reply may cost.

Some latency levers, such as fast mode, cost more money. Because she named no per-task limit and did not say speed at any price, the working limit is no extra cost. To open the door to paid levers, she names a per-task limit that covers them or states that speed at any price is acceptable.